An on-call engineer for a solar-panel monitoring product wants to reproduce a customer's request from a terminal. The production agent uses Claude Haiku 4.5 with a reasoning budget and thinks between tool calls, so the test must behave the same way.

The `ant` CLI covers this. Interleaved thinking with manual extended thinking needs a beta header, which `ant beta:messages create` sends through the `--beta` flag. The request body goes in as YAML through a heredoc.

```bash
ant beta:messages create --beta interleaved-thinking-2025-05-14 <<'YAML'
model: claude-haiku-4-5-20251001
max_tokens: 16000
thinking:
  type: enabled
  budget_tokens: 10000
tools:
  - name: panel_output
    description: Get today's output for a solar array.
    input_schema:
      type: object
      properties:
        array_id:
          type: string
          description: The array identifier.
      required:
        - array_id
messages:
  - role: user
    content: "Why is array B7 underperforming?"
YAML
```

The same header also works on Claude Opus 4.5, Claude Sonnet 4.5 and Claude Sonnet 4.6, where it is deprecated.